**Q: I'm new to the PR Review Toolkit plugin. I assume `/pr-review-toolkit:review-pr` needs me to name a review type or it won't know what to check. Is that so?**

No, the argument is optional. With nothing after it, `/pr-review-toolkit:review-pr` defaults to `all`, which runs all applicable reviews. When you want to narrow it, the command accepts these review aspects:

- `comments` analyzes code comment accuracy and maintainability.
- `tests` reviews test coverage quality and completeness.
- `errors` checks error handling for silent failures.
- `types` analyzes type design and invariants, if new types were added.
- `code` is a general review against project guidelines.
- `simplify` simplifies code for clarity and maintainability.
- `all` runs every applicable review.